When a session ends before a proof is finished, running the same problem again in the same run directory picks the work back up. The solo skill of Anthropic's math-proof plugin (`/math-proof:solo`) detects this by finding an existing `notes.md` and comparing the saved `problem.md` with the new input, disregarding whitespace and line-ending differences. Two cases lead to a stop instead: a mismatched problem, and a solution already recorded as complete. In both, the user is pointed to `DIR=<another directory>` for a fresh start.